**Troubleshooting: empty guest and departure fields in Claude Meetings activities**

These entries cover records returned by the Claude API's compliance activity feed, `GET /v1/compliance/activities`, about the Claude Meetings assistant and external guests.

*Symptom: `trusted_guest_id` is missing from a `meeting_assistant_updated` activity.*

Check `action` first. The field is set only when `action` is `guest_trusted` or `guest_trust_removed`, the two actions recording that the assistant was told whether to treat an external guest as a colleague in the meeting. If the action is one of those two and the field is still absent, the guest may have no lasting ID. Someone who joined by phone is an example, and such a guest has no ID to report.

*Symptom: no record shows a member changing their list of trusted guests.*

Those changes have their own types. `meeting_trusted_guest_added` records that a member added an external guest to their list of trusted guests for meetings, and `meeting_trusted_guest_removed` records a removal. Request them along with the in-meeting updates:

```
GET /v1/compliance/activities?activity_types[]=meeting_trusted_guest_added&activity_types[]=meeting_trusted_guest_removed&activity_types[]=meeting_assistant_updated
```

Match the results on `trusted_guest_id`, a tagged ID such as "mttg_01HX...". It is identical on every record of the same guest within the organization, and `meeting_assistant_updated` uses the same ID as `meeting_trusted_guest_added`.

*Symptom: `leave_cause` is empty on most `meeting_assistant_updated` records.*

This is expected. The field explains why the assistant left, so it is filled in only when `action` is `ended`. A failed join reports its reason in `join_failure_reason` instead. On an `ended` record, expect one of `meeting_ended`, `meeting_idle`, `asked_to_leave`, `removed_by_host`, `stop_requested`, `notice_not_posted`, `participants_not_verified`, `service_ended` or `unspecified`.